Half an hour of searching application logs has told a developer nothing about why traces from a pet-sitting marketplace's assistant stopped appearing. The Claude API sends those spans itself, so the quicker place to look is the Claude Console.

On the OpenTelemetry settings page, each destination, an OTLP endpoint with its credentials, has a state in the **Delivery** column. **Failing** means that the last delivery failed, and hovering over the word shows the last error, such as "Timeout" or "HTTP error (status 404)". That error points to a likely cause. **Disabled** means that the destination receives no spans, and hovering over it shows why. The API disables a destination when the endpoint sends a `3xx` redirect or all deliveries fail for 24 hours. The displayed state can be up to a minute late.